`File not found: <UUID>` is the 404 `not_found_error` body that the Claude Compliance API returns for a `claude_file_...` ID, from the file endpoints and the generated-file endpoints alike. It means the file was deleted, or its ID does not exist in any organization the key can read. The identifier in the message is the file's underlying UUID, which differs from the ID that the request sent.

```text
File not found: 0d3b8f72-6c1e-4a59-b2de-7f4c9a1e5b60
```